`roles/claude.admin`, `roles/claude.user` and `roles/claude.viewer` are the IAM roles that grant access to Claude Models on Google Cloud (Anthropic managed). Claude Models on Google Cloud (Google managed) relies on Agent Platform IAM roles instead. Both offerings work with Google Cloud credentials, Application Default Credentials included, yet each one's access is granted on its own.